A freelance developer builds expense dashboards for two clients: a moving company whose staff use claude.ai on Claude Enterprise, and a language-learning app that calls Claude from a Claude Console organization. Both ask to see spending split by area of work.

The Usage and Cost Analytics API serves both, but along different lines. For the moving company, the developer can report usage and cost by claude.ai project and by project tag, a label such as `cost_code` placed on a project. This capability is in beta, with the header `analytics-usage-cost-2026-08-24`, and it is limited to Claude Enterprise organizations.

The language app can't use those project reports. In a Claude Console organization, the developer breaks down cost by workspace instead, so that client's dashboard shows one section per workspace.